Access to "the hive mind of the firm" is what Ori Eldarov, CEO and founder of the AI-native investment bank OffDeal, said his firm's AI agent provides. Quoted in Anthropic's OffDeal case study, he said the agent is effectively "your deal team." The agent he was describing is Archie, a single general-purpose agent built on the Claude Agent SDK that handles work across every phase of a deal.